**Manual credential flow for MCP tunnels**

The manual flow is the fully supported alternative to programmatic access (automatic credential provisioning through Workload Identity Federation) for MCP tunnels on Claude Platform, which are in research preview. After creating the tunnel, you get the tunnel token, generate a CA certificate and register it yourself. You then give the token and your server certificate, as secrets, to the tunnel stack running in your network. The Helm and Docker Compose deploy guides each include a **Without programmatic access** tab for it.